In the `documentation` skill of Anthropic's Engineering plugin, "Show, don't tell" is the third principle, and it means using code examples, commands and screenshots. "Link, don't duplicate" is the fifth principle of technical writing on the list. It tells a writer to reference other docs instead of copying them.